**I figured I'd keep rewriting my Agent Skill's description until every one of my test queries passes. Any downside?**

Yes: overfitting. Tuning against the whole query set can produce a description that works for those exact phrasings and then fails on new ones, and you would have no held-out queries left to reveal it.

Split your queries into two groups instead. The train set, about 60% of them, is what you use to find failures and guide improvements to the description. The validation set, the other 40% or so, is set aside and used only to check whether those improvements generalize. With 20 queries, that works out to roughly 12 for training and 8 for validation.